**Attaching metadata hints to an MCP tool in Python**

A tool defined for MCP (Model Context Protocol) can carry metadata hints such as `readOnlyHint`, `destructiveHint`, `idempotentHint` and `openWorldHint`. The Python Claude Agent SDK gained a way to specify these hints in release 0.1.31. The related type became importable straight from the SDK package through a re-export, as the line below shows. The hints are supplied through the `@tool` decorator, in its `annotations` parameter.

```python
from claude_agent_sdk import ToolAnnotations
```